A consultant advising a pension fund is asked a practical question by the board: when a large investor rolls AI out to everyone, who does it work with, what does it actually deploy, and what target does it set?

She points to Norwegian Bank Investment Management (NBIM), manager of Norway's sovereign wealth fund. As Anthropic's financial services guide to building autonomous AI agents recounts, NBIM partnered with two companies, Anthropic and AWS, to deploy Claude across its whole organization. The deployment combined Claude for Enterprise with custom API integrations, and it covered work from investment analysis to administrative tasks. NBIM also set a numeric goal: 20% efficiency gains across all operations. The consultant can therefore answer all three parts: the partners were Anthropic and AWS, the tools were Claude for Enterprise plus custom API integrations, and the target was 20%.